A consultant belongs to two organizations on claude.ai and writes code on two laptops. She wants to know where to add a Claude plugin and what the install will be tied to.

The answer depends on the surface. For chat and Cowork, she adds plugins on the plugins page at claude.ai/customize/plugins, in claude.ai or the desktop app. That install is attached to her claude.ai account, for the organization she's in.

Claude Code reads plugins from the machine it runs on. She adds one by typing `/plugin` in a session or by using the `claude plugin install` command. Such an install is attached to the machine, at user, project, or local scope, and it isn't added to her account. A plugin installed on her account does also appear in Claude Code as a synced plugin at the next session start.